Two days before a school board meeting, an assistant principal needs a presentation on attendance. It has to use the district's slide design, one slide from last term needs rewording while the others stay put, and the board expects a chart and a diagram of the follow-up process.

Claude for PowerPoint, one of the four apps in Anthropic's Claude for Microsoft 365, does three things that match this list. It builds slides in the user's template, so new slides follow the district design. It edits what the user has selected, so he can select the text on last term's slide and ask for the rewording there. It also generates native charts and diagrams, meaning PowerPoint's own kind, for the attendance figures and the process. The template match comes from Claude inheriting the deck's slide masters, which hold the presentation's design rules.